Hana runs a nightly reporting agent built on the Claude Agent SDK. She has two wishes: calls to her own sales-lookup function should be approved ahead of time, and Claude should see only the few built-in tools that the report needs.

Two separate settings cover this. To pre-approve a custom tool, she adds it to her allowed tools. The entry is the fully qualified name, `mcp__{server_name}__{tool_name}`, where `{server_name}` is the key she gave the server in `mcpServers`. In TypeScript, with `salesServer` created by `createSdkMcpServer`, the `query()` options contain:

```typescript
options: {
  mcpServers: { sales: salesServer },
  allowedTools: ["mcp__sales__lookup_sales"]
}
```

In Python the matching option is `allowed_tools`.

To remove a built-in tool from Claude's context, she passes a `tools` array listing only the built-ins she wants. The built-ins she leaves off that array are the ones removed.